`match_subject_prefix` and `match_audience` are optional fields of `platform_federation_rule_created`, the Claude API compliance activity that `GET /v1/compliance/activities` returns for a newly created OIDC federation rule. `match_subject_prefix` is the matcher for the token's `sub` claim, if one was set. It is an exact match unless the value ends with `*`, which turns it into a prefix match, as in "repo:acme/*". An empty value matches any subject. `match_audience` is the token audience that the rule matches, if one was set.